**Troubleshooting: Claude makes one tool call per turn when you expected several**

In the Claude Messages API, a single assistant turn can hold several `tool_use` blocks, each a request to run one tool. This is parallel tool use, and it is on by default. If your agent sees only one call per turn, work through these checks.

**Check the history first.** Badly formatted tool results are the most common cause. When earlier turns show each result arriving in its own user message, that history "teaches" Claude to avoid parallel calls. Every `tool_result` block that answers one assistant turn belongs in one user message:

```json
[
  {"role": "assistant", "content": [tool_use_1, tool_use_2]},
  {"role": "user", "content": [tool_result_1, tool_result_2]}
]
```

**Then check the prompt.** Default prompting is not always sufficient. The stronger system prompt wraps its instruction in a `<use_parallel_tool_calls>` block:

```text
<use_parallel_tool_calls>
For maximum efficiency, whenever you perform multiple independent operations, invoke all relevant tools simultaneously rather than sequentially. Prioritize calling tools in parallel whenever possible. For example, when reading 3 files, run 3 tool calls in parallel to read all 3 files into context at the same time. When running multiple read-only commands like `ls` or `list_dir`, always run all of the commands in parallel. Err on the side of maximizing parallel tool calls rather than running too many tools sequentially.
</use_parallel_tool_calls>
```

**Confirm the fix with a number.** Gather the assistant messages from a run, discard those with no `tool_use` block, and compute the mean count of `tool_use` blocks across the rest. Working parallel calls should produce a value above 1.0. A value of exactly 1.0 means that every tool-calling turn in the run contained a single call.